An open-source contributor's pull request turns red on a security check after she edits the automation, and she needs to know what could have triggered it. In the anthropics/claude-agent-sdk-python repository, that check is `.github/workflows/workflow-hardening.yml`. According to the repository's CLAUDE.md file, it fails in these cases:

- A job that runs the Claude Code action, or mentions `ANTHROPIC_FEDERATION_RULE_ID`, breaks the firewall-runner protection (`runs-on: ubuntu-24.04-firewall`) or the auto-permission-mode protection (`--permission-mode auto` in `claude_args`).
- The network allow list, `.github/egress-firewall.yaml`, is missing, is empty, is not `mode: enforce`, or names a host with `*`.

She compares her edit against both lists. The check also has a blind spot: it cannot see a job that calls Claude another way. CLAUDE.md therefore says to check new workflows by hand too.